A freelance developer named Tunde has four client projects waiting to go live, and no two are built alike. One is a Node.js service, another is a Python app, the third is written in .NET, and the last is a plain site made of fixed files. Before he tries a new host, he wants to know whether it will accept all four.

The Claude marketplace listing for the CMO Studio plugin answers his question directly. CMO Studio is a plugin for putting apps online from Claude Code, Cursor or any AI agent, and its listing gives the hosting types as "Node.js, Python, .NET, static". Each of Tunde's projects falls under one of those four, with the fixed-file site counting as static. The same listing says Postgres databases, file storage and transactional email are available alongside the hosting, should any of the projects need them.